Five tickets sit on Amara's board at a sales software company, and each touches Zoom's meeting AI differently. She has the Zoom plugin for Claude installed and wants to label every ticket with the right skill.

The plugin's AI Companion Integration guide, in Anthropic's `knowledge-work-plugins` repository, maps use cases to skills. Letting an AI agent search and invoke tools over Zoom meeting context calls for **zoom-mcp**. Fetching a meeting summary after the meeting calls for **zoom-rest-api**. Pulling transcripts in a deterministic backend pipeline takes two skills together, **zoom-rest-api** and **zoom-webhooks**. Streaming transcripts in real time uses **rtms**. Controlling AI features inside embedded meetings uses **zoom-meeting-sdk**.

Amara's nightly transcript import therefore gets both the REST and webhook labels, while the ticket for streaming transcript text during calls gets **rtms** alone.